Blocking a prompt in Claude Code 2.1.299 also keeps the shell commands embedded in a skill or custom slash command from running. This follows from a change in order: the `UserPromptSubmit` hook is now called first, and the skill or command expands afterward. Skill authors should note a second timing change from the same version. When the hook is defined in a skill's own front matter, it does not fire on the invoking prompt, and its first run comes on the next prompt.